**Q: Status of budgeted thinking for Sonnet 4.6 on Claude Platform on AWS?**

*Writing a tech-debt ticket and need the exact status.*

Deprecated. On Claude Platform on AWS, extended thinking through the Messages API (`thinking.type: "enabled"` with `budget_tokens`) carries that status for both Claude Sonnet 4.6 and Claude Opus 4.6.

If the ticket covers other deployments, the status for those two models is also deprecated on Amazon Bedrock (bedrock-runtime), Claude Models on Google Cloud (Anthropic managed and Google managed), and Microsoft Foundry hosted on Anthropic. On these platforms the models still marked available are Claude Opus 4.5 and Claude Haiku 4.5.

The fix to write into the ticket is a move to adaptive thinking: drop the budget, change the type to `"adaptive"`, and choose an effort level to control depth and cost.